Left to choose among a target language's idioms, each translating agent would choose differently, and the ported codebase would turn into what the Claude Code Migration Kit calls "a museum of styles." To prevent this, the team records adopt-or-ban decisions once, for five areas: async model, standard library I/O, string/bytes policy, third-party dependencies and error model. Dependencies default to none until a rule names the specific crate or package. These decisions go in the table of Section 1, "Ecosystem adoption," in the kit's RULEBOOK.md template.